Claude Desktop on third-party (3P) is the version of the Claude desktop app that sends model inference through a provider configured by the organization using it. Model inference here means running the model to produce responses. Anthropic's Claude changelog gave this description on Sep 17, 2026, in the entry announcing that admins of Claude Desktop on third-party (3P) could turn on a built-in browser for Cowork and Code sessions.